Queries in the Common Room plugin for Claude default to the user's own territory, and the user does not have to request the lookup that makes this work. Any skill in this partner-built plugin (part of `anthropics/knowledge-work-plugins`) that is scoped by territory retrieves three things from Common Room on its own: the person's profile, their role and their "My Segments". All three come from what Common Room calls the `Me` object, which `references/me-context.md` describes further.